The Masnet plugin for Claude, built for Chile's public procurement, bundles one connector and seven skills. The Masnet MCP connector connects to mcp.masnet.com. The skills, which teach each workflow, are masnet-acciones-y-propuestas, masnet-bases-y-kim, masnet-configuracion, masnet-licitaciones, masnet-mercado-y-precios, masnet-ordenes-de-compra and masnet-primeros-pasos.